Spreadsheet formulas range from trivial sums to nested lookups that break in subtle ways. The developer of a formula-help add-in calls Claude on Microsoft Foundry (hosted on Anthropic) and is tired of hand-picking a reasoning token allowance for each kind of question.

Adaptive thinking takes no `budget_tokens`; Claude decides per request whether to reason and how much. Through the Messages API on Microsoft Foundry (hosted on Anthropic), 17 models offer it. They are Claude Haiku 5.5; Claude Sonnet 4.6, 5, 5.5, and 5.6; Claude Opus 4.6, 4.7, 4.8, 5, 5.5, and 5.6; Claude Fable 5, 5.1, and 5.2; and Claude Mythos 5, 5.1, and 5.2.

The developer picks one of these, stops sending the fixed budget, and sets `thinking` to `{"type": "adaptive"}`. The `thinking_tokens` value in the response's usage shows how much reasoning each formula received.